A generation job that needs 200k tokens in one response will not fit in a synchronous Messages API call to Claude Sonnet 5, where output ends at 128K tokens. A higher limit of 300k exists in beta, and it applies on the Message Batches API. Claude Haiku 5.5, Sonnet 5.5, Sonnet 4.6, Opus 5.5, Opus 5, Opus 4.8, Opus 4.7 and Opus 4.6 share it. The larger allowance requires this beta header:

```text
output-300k-2026-03-24
```